`skill_id` is the field that identifies an Agent Skill in a Claude API request, listed alongside `type` in `container.skills`. For Anthropic's pre-built Skills, which cover common document tasks, it takes one of four values: `pptx` for PowerPoint, `xlsx` for Excel, `docx` for Word and `pdf` for PDF. Any of them needs the code execution tool in the request, as all Skills used through the API do.